**Create Plugin Version with cURL**

Create Plugin Version is the Claude API endpoint `POST /v1/organizations/plugins/{plugin_id}/versions`. It adds a version to an organization-owned Plugin by uploading that version's files. A cURL call puts the Plugin's ID in the path, sets three headers and attaches a file:

```bash
curl https://api.anthropic.com/v1/organizations/plugins/$PLUGIN_ID/versions \
    -H 'Content-Type: multipart/form-data' \
    -H 'anthropic-version: 2026-10-21' \
    -H "Authorization: Bearer $ANTHROPIC_API_KEY" \
    -F 'files[]=@/path/to/file'
```

The key must be an Admin API key with the `write:plugins` scope, and only a Plugin in a `manual` marketplace takes uploads. The Plugins API serves Claude Enterprise organizations only; Claude Platform (Claude Console) organizations and organizations with HIPAA readiness enabled cannot use it.